Kenji, a financial analyst, uses Claude most days. His company has no rule about disclosing AI use, so he has kept quiet and planned to wait until someone writes one.

The missing policy is actually a good reason to begin now. He can start adding an AI diligence statement to his work: a short account of what AI assisted with, what he reviewed and changed, and his responsibility for the result. Doing so sets a personal standard of transparency, and his practice can inform the organization's policy when it arrives. The other step is to share the approach, for instance by showing his manager or team a statement from a recent report and explaining how he writes them. Early adopters often end up shaping the norms, so starting ahead of the policy may give Kenji some influence over it.